When the same application reaches Claude through several cloud platforms, it shouldn't assume that they all verify end-customer identifiers in the same way. Verification on each and every request happens on some platforms only. The identifier concerned is the user profile ID, which points to a user profile created in an Anthropic organization, and its checking rules vary with the cloud platform that receives the request.